# How to load skills into a container with the Claude Messages API

The optional `container` parameter of `POST /v1/messages` names a container that can be reused across requests. Its object form also lists skills to load in that container.

1. **Choose the object form.** A plain string is enough to identify a container. Loading skills calls for an object, which has two optional fields: `id`, the container id, and `skills`, an array of at most 20 entries.
2. **Give each skill a type.** Use `"anthropic"` for a built-in skill and `"custom"` for a user-defined one.
3. **Add the skill ID.** `skill_id` is a string between 1 and 64 characters long.
4. **Decide on a version.** `version` is optional and has the same length range of 1 to 64 characters. Supply a specific skill version, or `"latest"` for the most recent one.
5. **Describe the job in the system prompt.** The optional top-level `system` parameter gives Claude context and instructions, for example a role or a goal. It accepts a string or an array of text blocks.

In the request body below, `YOUR_SKILL_ID` and `YOUR_CONTAINER_ID` are placeholders for real values:

```json
{
  "model": "claude-sonnet-5-6",
  "max_tokens": 4096,
  "system": "You prepare weekly sales summaries for a small retail team.",
  "container": {
    "id": "YOUR_CONTAINER_ID",
    "skills": [
      {"type": "custom", "skill_id": "YOUR_SKILL_ID", "version": "latest"}
    ]
  },
  "messages": [{"role": "user", "content": "Summarize this week."}]
}
```

A single entry appears in `skills` here, and up to 19 more would fit within the limit.